A syn identifier, such as syn51543273, points to a specific item in Synapse, and it can be written directly into a prompt when using the Synapse.org connector in Claude. It works for projects, files and datasets. For a file, a user might ask "What's the processing history for file syn51543273?" A dataset can be named the same way, as with syn66364675.